A partner at a small law office doubts that AI has any place in her practice, since clients pay for her judgment. Still, formatting and filing eat hours she would rather give to hard cases.

Anthropic said its May 2026 data suggested that people use Claude Cowork to assemble and structure the information they can use to act on their expertise. It offered three hypothetical illustrations, not case studies. A lawyer might use Claude Cowork for document formatting and filing, leaving more time to apply legal judgment to challenging cases. A hiring manager might use it to schedule meetings and synthesize interview feedback, then spend more time on candidate conversations and evaluating work samples. A team lead might have it produce the slide deck explaining a difficult decision, which frees them up to make those tough calls.